**Where did the token go? Reading an MCP agent from creation to session**

Developers who see this Python SDK code for the first time often look for a GitHub token and find none. It creates an agent in Claude Managed Agents that uses a Model Context Protocol (MCP) server, with `client` as the SDK client.

```python
agent = client.beta.agents.create(
    name="GitHub Assistant",
    model="claude-opus-5-6",
    mcp_servers=[
        {"type": "url", "name": "github", "url": "https://api.githubcopilot.com/mcp/"},
    ],
    tools=[
        {"type": "agent_toolset_20260401"},
        {"type": "mcp_toolset", "mcp_server_name": "github"},
    ],
)
```

The call sits under `client.beta`. The MCP connector is in beta, with the beta header `managed-agents-2026-04-01`, on the Claude API, Amazon Bedrock, Claude Platform on AWS and Claude Models on Google Cloud (Anthropic managed).

The missing token is intentional. Agent creation only says which servers to connect to, by name and URL. Credentials arrive in the second step, when a session references a vault, which is a collection of credentials registered in advance. Below, `environment` and `vault` are resources created earlier:

```python
session = client.beta.sessions.create(
    agent=agent.id,
    environment_id=environment.id,
    vault_ids=[vault.id],
)
```

The agent definition stays reusable and free of secrets, and another session of the same agent can pass a different vault and authenticate with its own credentials.

Once the session runs, expect approval requests. The `mcp_toolset` above sets no `permission_policy`, so the default `always_ask` applies and a user has to approve each MCP tool call before it is made. Amazon Bedrock is the exception to this walkthrough: its default permission policy differs, and AgentCore Gateways take the place of server URLs.